**Desktop extensions in Claude Desktop: where do the tokens go, and who rotates them?**

There is no token management to do. Desktop extensions are installable packages that run Model Context Protocol (MCP) servers locally for Claude Desktop, and they automatically make use of the user's existing SSO (single sign-on) and browser sessions. Since the extension works with sessions the user already has, nobody needs to manage tokens for it.

As for location, credentials stay securely on user devices. The MCP server runs on the same machine where the person is already signed in, and it uses that existing authenticated context to reach internal systems.